Builders who want to find where AI offers their biggest opportunity can map their current work onto four competencies: Delegation, Description, Discernment and Diligence, known as the 4Ds. The Claude Academy course AI Fluency for Builders includes this exercise at its start, along with writing a reusable brief that gives AI the builder's values, constraints and context, and distinguishing the inner loop from the outer loop. All three activities belong to the module "Introduction and AI Fluency framework."